**Two plugins, one name**

Priya, a freelance web developer, is tired of typing long plugin identifiers and asks whether the short name is enough when updating. For weeks `claude plugin update formatter` works. Then she installs a client's plugin that is also called `formatter`, from a different marketplace (a catalog that offers plugins), and the command stops updating anything.

This is intended behavior in Claude Code. `claude plugin update` takes a bare plugin name and matches it against the plugins she has installed. Once installed plugins from different marketplaces share that name, it refuses to update and prints the qualified commands, in the form `plugin-name@marketplace-name`, that she can run instead. She copies the one she wants:

```bash
claude plugin update formatter@my-marketplace
```

The bare name remains fine for any plugin whose name is unique among her installs.